The director of an adult education center is brainstorming where a talking AI might fit, from helping learners study to letting them rehearse a tense conversation with a boss. Anthropic's case study on Hume AI lists the use cases that Hume's Claude-powered EVI platform enables. EVI is Hume's voice-to-voice AI platform, and the five uses named are practice sessions for difficult emotional interactions, mental health support conversations, customer service interactions, AI tutoring, and personal digital assistants. Both of the director's ideas appear on that list: studying matches AI tutoring, and rehearsing a tense conversation matches practice sessions for difficult emotional interactions.